`sandbox.network.strictAllowlist` makes Claude Code deny sandboxed commands any host outside the allowlist. That allowlist consists of `allowedDomains` plus the domains from allow rules that apply to the sandbox. When `allowManagedDomainsOnly` is set, it shrinks to the managed settings entries alone. With `strictAllowlist` on, Claude Code also ignores a repository's allowlist entries and auto mode's per-command allowed domains.